**Self-modification protection and the Claude Code Migration Kit**

The CLAUDE.md of Anthropic's Claude Code Migration Kit covers the case where the platform's own safeguards, its self-modification protection, block Claude from editing settings.json, the file that denies expensive commands inside loops. The block is not an error to work around. Instead, the human makes the edit manually or serves as build daemon per `prompts/05`. Routing around a live deny is forbidden no matter which layer enforces it. The file records that Run 3's agent was blocked at exactly this point and correctly escalated.